A month's cost report by project in the Usage and Cost Analytics API (beta, Claude Enterprise) needs a name lookup for that same month. The range runs from the first of the month to the first of the following month, because the end date is excluded. In the Claude Enterprise Analytics API, Get Chat Project Usage and Get Project Usage take these dates as `starting_date` and `ending_date`, so November 2026 is `starting_date=2026-11-01` with `ending_date=2026-12-01`. The cost request itself uses different names, `starting_at` and `ending_at`.